An IT administrator is asked to approve linking Claude to the legal department's system. Two questions come to her first: will a colleague using Claude see more records than that colleague could open directly, and will there be a record of what was done?

LawVu, the platform for in-house corporate legal teams, answers both in its Claude marketplace listing. The listing states: "Access is scoped to each user's own permissions and record access in LawVu and provides a full audit trail." On LawVu's account, then, what Claude can reach depends on who is using it. A person's existing permissions and record access in LawVu set the limit, so two colleagues with different access would reach different records through Claude. The full audit trail that LawVu describes addresses the administrator's second question.